**`/terminal-setup` and Zed's `keymap.json`**

`/terminal-setup`, the Claude Code command that makes Shift+Enter insert a newline, updates Zed's `keymap.json` in place. When the keymap already has bindings and none of them is a Terminal `shift-enter`, Claude Code first backs the file up to a copy in the same directory, with a name such as `keymap.json.1a2b3c4d.bak`. It then merges the Shift+Enter binding into the keymap and keeps your other keybindings and comments. A keymap that is a symlink must be edited by hand instead.